To spread a Mythos turn over several Messages API requests on AWS, match the version to the offering. Claude Mythos 5.2 is listed on Amazon Bedrock (bedrock-runtime), Claude Mythos 5 on Amazon Bedrock, and Claude Mythos 5.1 on both. Claude Platform on AWS isn't an option, as its list has none of the three. The feature in question is the Resumable Messages beta, which bedrock-runtime supports through InvokeModel but not Converse, and which neither Bedrock offering provides in AWS GovCloud.